**Skills in Claude: availability and organizational setup**

A skill gives Claude access to specialized knowledge and workflows, extending what it can do. Skills are offered on the Free, Pro, Max, Ultra, Team, and Enterprise plans, and they work only when code execution is enabled. Outside the Claude apps, skills are available in Claude Code and, in beta, to all API users who use the code execution tool.

On Team and Enterprise plans, the feature is controlled at the organization level. The relevant switches are in Organization settings > Plugins & skills, on the "Policy" tab, where both Cloud code execution and file creation and Skills need to be enabled. A Team organization has the feature enabled by default. On Enterprise, an owner must check that both settings are on. Organizations with HIPAA readiness or another regulated configuration start with skills off, and an admin can enable them.

Once the organization has skills enabled, members can toggle on example skills and upload personal skills of their own. Owners can also provision a skill, which means supplying it to all users. A provisioned skill carries a team indicator in each member's Skills list, and each member can switch it on or off according to preference.

Members of Team and Enterprise organizations see their skills list divided into three sections. Personal skills holds what the member created or uploaded. Shared with you holds skills from colleagues, which remain off until the member turns them on, although on Enterprise plans some arrive already turned on. Organization skills covers skills published to the organization and skills an owner has provisioned; these are installed from the directory rather than enabled from the list.